**Do I have to write API code just to retrace one session?**

A colleague asked what our agent actually did during yesterday's run. I assumed that with Claude Managed Agents the only way to answer is scripting against the events API.

**Answer:** No script is needed for that. Open the session viewer in the Claude Console, which shows what an agent did in a Claude Managed Agents (beta) session.

Other tools suit other jobs. The events API lets you copy a session's events to your own logs before deleting it. Webhooks such as `session.status_idled` tell you when a session needs attention. Long sessions have too many events for a person to read, and for those you can run an optional offline review job that has Claude read the events.